**Reserve, extend, release: a campground bot picks the wrong one**

Campers chat with a bot on `claude-sonnet-5-5` that has `reserve_pitch`, `extend_pitch` and `release_pitch` as separate functions. It sometimes reserves a second pitch when a camper only wants another night.

Claude Platform's guidance for tool definitions is to consolidate related operations. Fewer, more capable tools reduce selection ambiguity and make the tool surface easier for Claude to navigate. In a code-hosting bot, `create_pr`, `review_pr` and `merge_pr` would become one tool with an `action` parameter. The campground does the same in its Claude API `tools` entry:

```json
{
  "name": "manage_pitch",
  "description": "Manages a campsite pitch booking. Use reserve for a new stay, extend to add nights to an existing stay, and release to cancel. It does not return prices.",
  "input_schema": {
    "type": "object",
    "properties": {
      "action": {"type": "string", "enum": ["reserve", "extend", "release"]},
      "pitch": {"type": "string"}
    },
    "required": ["action", "pitch"]
  }
}
```